**Where to put error handling for mounts in Claude Managed Agents**

Code that mounts files or repositories for a hosted agent should expect mount problems at the very start of a run. Claude Managed Agents resolves resources while the session is being created, so a bad mount is reported before tokens have been spent. Provisioning of the sandbox, where tools run, is not part of that step. The place to catch a mount failure is around session creation, the `sessions.create()` call.